**I'm new to administering this, so apologies if it's obvious. I just edited our organization's banner message in the Claude for Government portal and I'd like my test machine to look for it. Is waiting on the timer my only option?**

Waiting is one option, and relaunching the app is the other. Claude Desktop re-checks Claude for Government for configuration changes each time it launches, in addition to the periodic check that it runs while open. Quitting Claude Desktop on your test machine and starting it again therefore triggers a check. If you leave the app running, the periodic check comes about every 10 minutes, or about every 30 minutes on Claude Desktop versions earlier than 1.46388.1. Neither route requires you to push anything to the device.